**Branch protection and `@` includes in Code Review**

Branch protection decides whether Code Review, Claude Code's pull request reviewer, expands the `@` lines in a root `REVIEW.md`. An `@` line, such as `@review-api.md`, names another file of review instructions. When `REVIEW.md` is read from a protected branch, the file's contents replace the line. When it is read from an unprotected default branch, the line remains in `REVIEW.md` as plain text, and if the pull request changes the file that the line names, the line is left out.